**Why an Entra token function runs more than once**

A developer who adds logging to the function that fetches a Microsoft Entra token in an Azure Kubernetes Service (AKS) pod will see it run repeatedly. This is expected: each time the Anthropic SDK refreshes its Claude API access token, it invokes the token provider anew, wherever the option takes a provider. Obtaining the Entra token is the only job left to the pod's own code, because the SDK owns both the `POST /v1/oauth/token` exchange and the refreshing. In the Python SDK, the option that sets up this division of work is `identity_token_provider`.